The worker's tool call limit is the backstop in the Python SDK's self-hosted worker for Claude Managed Agents (beta). A backstop is the fallback that ends a hung call to a wrapped MCP server (an MCP server whose tools the worker calls through an MCP client) when the client has no timeout. In Python this limit fires after 325 seconds, and only then does the hung call become an error tool result.